A logistics company already runs a server that exposes shipment-tracking tools through MCP, an open standard. Rafael has listed that server on his agent under the name `shipping`, and now he needs the place where its tools get configured.

In Claude Managed Agents (beta, header `managed-agents-2026-04-01`), that place is the `tools` array of `POST /v1/agents`. An entry with `type: "mcp_toolset"` holds the configuration for tools from one MCP server defined in `mcp_servers`:

```json
{
  "type": "mcp_toolset",
  "mcp_server_name": "shipping"
}
```

`mcp_server_name` is required, takes 1 to 255 characters, and must match a server name in the agent's `mcp_servers` array. Rafael therefore uses `shipping`, the name he gave the server, and not its URL. Optional `default_config` and `configs` fields on the same entry adjust whether tools are enabled and how calls are approved. An agent may have at most 256 tools across all toolsets.